**Q: During CMEK setup, do I export my key material and hand it over to Anthropic at some point?**

There is no such handoff. With customer-managed encryption keys (CMEK), your key stays inside your key management service (KMS), whether that is AWS KMS, Google Cloud KMS, or Azure Key Vault, and it never leaves. Anthropic keeps no copy of it either. The arrangement works because Anthropic encrypts your stored data with its own data keys and only asks your KMS to wrap (encrypt) or unwrap them. The data keys cross between Anthropic and your cloud, while your key remains where you created it.